**Q: I keep seeing "sandbox skill" in the type names for Claude Managed Agents on Amazon Bedrock. What is one, and what forms can it take?**

A sandbox skill is a folder of skills for the session's sandbox. It comes in two variants, which the type names call a sandbox path skill and an S3 mount skill.

The params type, `BetaManagedAgentsSandboxSkillParams`, is either `BetaManagedAgentsSandboxPathSkillParams` or `BetaManagedAgentsS3MountSkillParams`. API responses return `BetaManagedAgentsSandboxSkill`, which is either `BetaManagedAgentsSandboxPathSkill` or `BetaManagedAgentsS3MountSkill`. The folder can be a single skill or can contain several, depending on where its `SKILL.md` files are located.